**Once I know a Claude API beta's name, I'm in, right?**

*My understanding is that the `anthropic-beta` header is a pure opt-in switch, so anybody who types the string correctly gets the feature.*

Knowing the string isn't always enough. The `anthropic-beta` header, which the Python SDK fills in from its `betas` parameter, tells the Claude API which experimental feature you want, but your organization also needs access to that beta. Without access, a perfectly typed name is rejected with a `400` error of type `invalid_request_error`, the same error that an invalid name produces. So a `400` on a beta request doesn't prove that you made a typo. When the value matches the feature's documentation character for character, missing access for your organization is the other documented cause.